**STREAM_CLOSE_REQ and STREAM_CLOSE_RESP in Zoom RTMS**

`STREAM_CLOSE_REQ` (`msg_type` 21) and `STREAM_CLOSE_RESP` (`msg_type` 22) are the Zoom RTMS messages that let a backend terminate a stream cleanly, according to the March 2026 notes in the manual WebSocket example of the partner-built Zoom plugin (anthropics/knowledge-work-plugins). The example's `closeStream` function looks up the stream's signaling WebSocket and sends the request there with the stream's `rtms_stream_id`:

```javascript
function closeStream(streamId) {
  const signalingWs = signalingConnections.get(streamId);
  if (!signalingWs) return;

  signalingWs.send(JSON.stringify({
    msg_type: 21, // STREAM_CLOSE_REQ
    rtms_stream_id: streamId
  }));
}
```